Every Monday a shopper insights analyst shares retail numbers with store planners, and she is tired of answers where currency, percentages and charts look different each time and nobody can tell where a figure came from. She uses Claude with her Vazen data and wants the figures shown in a set way.

The Ask Vazen plugin for Claude includes a skill for this, called present-retail-data. According to its marketplace listing, the skill sets how to present retail figures. It covers money, percentages, shares and counts; chart colours and layout; and naming where the figures come from. The listing says to use it whenever an answer reports sales, space, share or shopper figures, so her weekly questions about shopper counts or sales share fall within its intended use.